Noor runs integrations for a translation service. A customer deleted the country from their account page, so her sync code tried to blank the same value on the customer's record in the Claude API by sending `null`. The request was rejected.

That behavior is by design in the Claude API's Update User Profile endpoint, `POST /v1/user_profiles/{user_profile_id}`. The `external_user_details` body parameter holds details about the entity that the profile represents, as the platform states them. Each field sent replaces the stored value, and an omitted field stays unchanged. Once set, a value cannot be cleared, and `null` is rejected.

Noor can omit `country` to keep it, or overwrite it with another value:

```json
{"external_user_details": {"country": "US"}}
```

The parameter is not accepted under the legacy `user-profiles-2026-03-24` and `user-profiles-2026-08-18` beta headers.